Adding a borrowed helper broke things for a film-subtitling studio. Its lead agent and timing helper both fix where their inference runs, while a glossary helper from another team sets nothing. Saving the lead with all three now returns a 400 validation error.

Claude Managed Agents (beta) requires inference geography pins to be uniform across a team. The pin is `model.inference_geo`. The coordinator and every agent on its roster must all carry the same value, or all leave it unset. Two pinned and one unset is a mismatch, and so are two different values.

The studio either gives the glossary helper the same `inference_geo` as the others or removes the pin from all three. The check applies at two moments: when the agent is saved, and when a `model` override at session creation changes any of the pins. A team that saved cleanly can still be rejected at that second point.